Leaving the retiring Intuit QuickBooks connector in Claude starts with its replacement. A user opens Plugins, adds the new Intuit QuickBooks plugin, and connects an Intuit account. After switching, the December 7, 2026 Claude changelog says, the user should move their automations and skills over and then disconnect the older QuickBooks connector.